`iteration` is a 0-indexed revision counter found on all three outcome evaluation events in Claude Managed Agents (beta): `span.outcome_evaluation_start`, `span.outcome_evaluation_ongoing` and `span.outcome_evaluation_end`. These events track a grader as it scores an agent's work against a rubric. The first evaluation is numbered `0`, the re-evaluation that follows the first revision is numbered `1`, and the count continues from there.